Every call to `solve_timetable` in a school scheduling assistant gets the same treatment: a helper replies at once that the job has started and delivers the schedule later. The team then enables programmatic tool calling, in which code that Claude writes calls the application's tools, and the helper needs a new check.

The helper relies on async tools in the Claude Messages API, answering a call with a `tool_result` whose `status` is `"running"`. That option doesn't cover calls from code. A `tool_use` block whose `caller` field names code execution was made by Claude's code, and such a call can't be async. The application must give it a final result instead of a running one.

So the helper reads `caller` first. Direct calls from Claude can still be async. Calls from code execution get a final result within the roughly 4 minutes that the code waits.